"When a JWT from issuer X has claims that look like Y, mint a token for service account Z with scope S." A policy of this form decides whether a workload's JWT turns into Claude API access. Y stands for the match conditions, Z for the target service account, and S for the OAuth scope, and the policy sets the token's lifetime too. Anthropic's Workload Identity Federation stores it as a federation rule, the issuer-to-service-account binding whose ID begins with `fdrl_`.